**Q: Can my Claude plugin show something interactive in the conversation? And is there anything to smooth sign-in for enterprise users?**

Two MCP extensions address those needs. MCP Apps provides interactive UI inside chat. Enterprise Managed Auth provides zero-touch OAuth for enterprise users. Anthropic presents both as ways for developers to improve the experience of using a plugin, which is a package of MCP connectors, Agent Skills, or both.

Anthropic named these two extensions on September 25, 2026, alongside its statement that Claude supports MCP 2.0, the common name for the latest MCP spec. It also said at that time that support for more MCP features and extensions was coming soon.